# How `/policy-diff` Verifies That a Rule Is in Force

Step 0 of the `/policy-diff` workflow, in the regulatory-legal plugin of Anthropic's anthropics/claude-for-legal repository, comes before any comparison of a rule with policy. It directs Claude to confirm that the rule is actually in force, following this procedure.

1. **Look for red flags.** The skill names three: an applicability or compliance date more than 30 days past with no confirmation that it wasn't delayed, a rule more than 12 months old, and a politically contentious final rule. The last is listed because major rulemakings are frequently challenged.

2. **Investigate any flag.** Claude consults a research MCP, web search if that is enabled, or the Federal Register docket. It searches for delays, stays, injunctions, rescission proposals, vacatur or amendments.

3. **Proceed if the rule is confirmed in force.**

4. **Warn if verification is impossible because no tools are connected.** This banner appears above the header, ahead of all content:

> `⚠️ RULE STATUS UNVERIFIED — I could not confirm this rule is currently in force. Final rules are frequently stayed, enjoined, delayed, or rescinded after publication. Do not treat any compliance date below as binding until you confirm the rule's status at the Federal Register docket or with outside counsel.`

5. **Tag the dates.** In that case each due date in the output carries `[due date per published rule — status unverified]`.

6. **Pass the uncertainty along.** A gap handed to the `gap-surfacer` skill is marked as follows, so that a published date by itself never routes it to an Overdue bucket:

```
status_verified: false
```